"How long after an Anthropic launch can we try a new model, and when does our current one go away?" The product manager of a fitness-coaching app puts both questions to the backend developer, who has been padding the roadmap with a guessed delay because the app reaches Claude through AWS.

The app uses Claude Platform on AWS, where Anthropic operates the service and AWS provides authentication and billing integration. New models typically launch there on the same day as on the first-party Claude API. That timing is typical and not guaranteed, so the developer should confirm availability before promising a date.

For the second question, Claude Platform on AWS follows the first-party Claude API's lifecycle schedule. Deprecation and retirement dates come from Anthropic's Model deprecations page, so one calendar covers both platforms. Claude Opus 4.5 (`claude-opus-4-5`), for instance, is available on Claude Platform on AWS and marked deprecated.